# Worked example: updating a Claude Opus 4.5 extraction job for Claude Fable 5.2

A batch of product descriptions is turned into JSON through the Messages API. On Claude Opus 4.5 the job sends:

- `temperature` and `top_p`
- `thinking: {type: "enabled", budget_tokens: N}`
- `output_format` on one route, and an assistant prefill (a partial assistant turn for the model to continue) on another
- the beta headers `effort-2025-11-24`, `interleaved-thinking-2025-05-14`, `fine-grained-tool-streaming-2025-05-14`, and a context-window header

Migration groups for older Claude Opus models stack. Claude Opus 4.5 falls under "4.7 or earlier", "4.6 or earlier", and "4.5 or earlier", so all three apply on the way to `claude-fable-5-2`.

**From the 4.7 group,** the context-window header is dropped. Had the job rebuilt history to update instructions, it would send a mid-conversation system message instead.

**From the 4.6 group,** `temperature` and `top_p` are deleted, as `top_k` would be. The manual thinking budget gives way to an effort level, the setting that governs thinking depth.

**From the 4.5 group,** the prefill becomes a system prompt instruction, and tool input goes through a standard JSON parser. The `output_format` parameter becomes `output_config.format`, spelled `output_config.format_` in Ruby, `outputConfig.format` in Java and PHP, and `OutputConfig.Format` in C# and Go. An organization that uses customer-managed encryption keys sends neither format parameter and validates the JSON in its own code.

The three remaining headers are removed as well. Dropping `fine-grained-tool-streaming-2025-05-14` has a follow-up: fine-grained streaming is turned on individually for each user-defined tool that needs it.